A crop-advisory service for farmers runs on an Azure VM and exchanges its managed identity token for Claude API access. Its developer would like to accept only one-hour tokens, and tries requesting a new token from Azure every few minutes. The same long-lived token keeps coming back.

The polling cannot work. Azure issues managed identity tokens with up to 24 hours between `iat` (issued at) and `exp` (expiry), caches each resource's token for that window, and has no way to force an early refresh. The fix belongs on Anthropic's side of Workload Identity Federation: the federation issuer, the record for the Microsoft Entra tenant, needs this setting for managed identity workloads.

```json
"max_jwt_lifetime_seconds": 86400
```

There is a cost. Accepting a longer lifetime means that a leaked Entra token remains exchangeable for longer.